**Q: I'm new to Claude Code, and it stops to ask my permission constantly. I wanted to start a big refactor and go get lunch. Is something misconfigured?**

Nothing is misconfigured. As Anthropic described them in March 2026, Claude Code's default permissions are purposefully conservative: every file write and every bash command asks for approval. Anthropic calls this a safe default and also acknowledges the cost you ran into. You can't kick off a large task and walk away, because Claude will request frequent human approvals along the way. Anthropic raised this limitation when introducing auto mode, a permissions mode in Claude Code that lets longer tasks run with fewer interruptions.